**How to inspect an unfinished block with `incomplete_content`**

A response from the beta Messages API (`POST /v1/messages`) can stop before a content block finishes. The block left out of `content` for that reason is held in the optional `incomplete_content` array.

1. **Get the list.** The array is `[]` when no block was left out or when the block is not shown. It is also `[]` in the streaming `message_start` event, so a streaming client builds the list from the block that closes with `incomplete: true`.

2. **Branch on `type`.** `incomplete_text` has `text` and `citations`. `incomplete_thinking` has `thinking`. The three tool types, `incomplete_tool_use`, `incomplete_server_tool_use` and `incomplete_mcp_tool_use`, have `name`, `tool_use_id` and `partial_json`, and the MCP type adds `server_name`.

3. **Parse tool input defensively.** `partial_json` is the input so far. It can be empty, and it can be invalid JSON.

```python
# Python, on the parsed JSON response
import json

for item in response.get("incomplete_content", []):
    if item["type"] == "incomplete_text":
        print(item["text"])
    elif item["type"] == "incomplete_thinking":
        print(item["thinking"])
    else:
        try:
            print(item["name"], json.loads(item["partial_json"]))
        except json.JSONDecodeError:
            print(item["name"], "unparseable:", item["partial_json"])
```

4. **Keep these items out of later requests.** An `incomplete_content` item must not be sent back to the API.

5. **Check where the output went.** `usage.output_tokens_details`, which can be null, splits output tokens by category for observability, such as the share spent on internal reasoning that may have been summarized before return. It is read-only, and `usage.output_tokens` stays the inclusive total used for billing.